To test failure handling offline, the developer of a board-game rules helper on Claude Opus 5.6 writes a fake server and needs realistic wording for the rejection that follows a rewritten conversation.

That rejection is the Claude API's history-editing 400. It means the system prompt, tool list or an earlier message changed since a thinking block (the model's returned reasoning) was produced. The text reads:

```
messages.N.content.M: Invalid `signature` in `thinking` block. The block is bound to a different conversation. Remove the block, or set `thinking.block_binding.prefix_mismatch_behavior` to "drop_block".
```

One fixed string is not enough for the fake server. When the request did not send the beta header (`thinking-binding-controls-2026-08-01`), a sentence naming that header is added. A further sentence naming the first message that changed is optional. The tests should cover the message with and without each addition.